**Missing information is not a reasoning problem**

Imagine asking Claude Opus 5.6 for an order total without giving it the prices. More deliberation cannot produce the figures, because Claude works only from its training, the prompt it receives and the results that tools return. The prices need to be added to the prompt or delivered through a tool result. This boundary applies to thinking in the Claude API: it lets Claude test approaches and check results, and it adds no facts.